**Keeping the checked URL and the opened URL identical**

A policy's verdict means little if the browser then interprets the address differently. In the beta browser toolset for the TypeScript and Python SDKs, a model such as `claude-sonnet-5-6` may ask for `iana.org` with no scheme, and the driver's `navigate` receives that text unchanged. A policy that prepends `https://` does so only for its own check. Both places should therefore complete the URL with one rule, which the TypeScript example expresses as `SCHEME_PREFIX`:

```typescript
const SCHEME_PREFIX = /^[a-z][a-z0-9+.-]*:/i;
const withScheme = SCHEME_PREFIX.test(url) ? url : `https://${url}`;
```